**One session instead of a spec handoff**

Analysts writing a spec for designers to parse is the traditional way to move from requirements to design. An alternative folds both activities into a single working session with an agent, steered by standards that have been encoded as skills, with versioning in Git. That approach defines the Design stage of the AI-native software development lifecycle (SDLC) in Claude Academy's AI-native SDLC playbook.